An operations engineer for an online bookstore's recommendation service prefers the terminal to console wizards. He must create an AWS key for the company's Claude data and hand an identifier to the colleague who administers Claude. For customer-managed encryption keys (CMEK) with AWS KMS, the AWS CLI creates the key in one command. He saves the key policy, which grants Anthropic's IAM role access, as `key-policy.json` and runs this with the key's region in place of `<REGION>`:

```bash
aws kms create-key \
  --region <REGION> \
  --description "Anthropic CMEK" \
  --key-usage ENCRYPT_DECRYPT \
  --policy file://key-policy.json
```

The identifier to hand over is the key ARN, which whoever adds the key in Claude needs. It appears as `KeyMetadata.Arn` in the output. In the AWS KMS console, it can be copied by opening the key under **Customer managed keys**.